**What `request_counts` holds on a Message Batch**

*`request_counts`: is that only the number of requests I submitted?*

It's a breakdown, not a single total. On a batch in Claude's Message Batches API, `request_counts` counts the requests that are still processing, plus the requests with each of the four result types: `succeeded`, `errored`, `canceled` and `expired`. A batch of two requests that was just created shows this object:

```json
{
  "processing": 2,
  "succeeded": 0,
  "errored": 0,
  "canceled": 0,
  "expired": 0
}
```

The object is part of the batch returned by `messages/batches/retrieve`, where it appears as `message_batch.request_counts`. It only gives numbers. To learn which requests ended with which type, read the batch results and use each one's `custom_id`.